**Worked example: following one project through the Ultralytics YOLO plugin**

Suppose a developer has a folder of images and wants a YOLO model that can later run on a webcam. The Ultralytics YOLO plugin in the Claude marketplace divides this kind of work among agent skills, and four of them match the stages of this project.

*Stage 1, the data.* The images need to be uploaded and annotated. That is the territory of yolo-datasets, the skill for uploading, annotating, building, converting, analyzing or debugging datasets in Ultralytics Platform or local YOLO. Platform dataset management falls under it, as do Smart and Batch Annotation.

*Stage 2, the model.* Next the developer has to settle on a family and a size. The yolo-models skill is meant for choosing or comparing Ultralytics models in Platform or code. The families it names are YOLO26, YOLO11, YOLOv8, YOLO-World, YOLOE, SAM, SAM2, FastSAM, RT-DETR and YOLO-NAS, and the sizes are n, s, m, l and x.

*Stage 3, the training run.* Training, fine-tuning and validating belong to yolo-training, whether the run happens in Platform, on cloud GPUs or in local code. It covers these entry points:

```
model.train()
yolo train
yolo val
```

Remote metric streaming and settings such as epochs, batch, imgsz and devices are also within its scope.

*Stage 4, the predictions.* Inference means running the trained model on new input, and yolo-inference handles testing, running or deploying it on images, video, webcams or streams. In Platform the tools are Platform Predict and dedicated endpoints. In code the developer would turn to `model.predict()` or `yolo predict`.